Tomás, a backend developer, wanted one of his Claude Code rules gone for good. He removed it from inside Claude Code, assumed the job was done, and almost scrolled past a line reading `Turned off <rule> for now, but couldn't delete it from the settings file`.

That message means the removal only half succeeded. Claude Code has switched the rule off for the time being, but the entry still sits in a settings file because Claude Code could not delete it there. To finish, Tomás opens the settings file that lists the rule and removes the rule from it himself. In the real message, `<rule>` is replaced by the rule in question, so he knows which entry to look for. The advice is the same in the CLI, the Desktop app and cloud sessions.